Extra `text` entries at the end of a `tool_result` block hold connector text that Claude passed through a file instead of writing it in the conversation. This happens in some organizations, and the entries are normally present when it does. They appear in remote (cloud) session transcripts from the Compliance API for Claude Enterprise, and local session transcripts, which cover sessions on users' machines, do not include them. A scan of a remote transcript therefore has to read tool results as well as tool inputs.